**For my run-history table, how do I record the final state of workflow runs when a Managed Agents session gets archived versus deleted?**

The two cases differ in Claude Managed Agents (beta). When an archive succeeds, every open workflow run, meaning an unfinished background execution of the agent's multi-agent program, ends with `{"type": "stopped"}`. The closing events aren't delivered on the stream, though: neither the run's `workflow_run.status_ended` nor the `workflow_run.phase_ended` of a phase that was still open arrives there. List the session's events to read them. When a delete succeeds, no `workflow_run` event reports the end of the session's runs at all, so code waiting for one will never see it. To capture endings before a delete, ask the agent to stop its runs or let them finish first.